After a successful denial of a spend limit increase request in the Claude API's beta organization API, the response describes the request in ten fields. `id` identifies it, `actor` names the submitter, and `created_at` gives a date-time. `status`, `resolution`, `resolved_at` and `resolved_by` describe where it stands, while `period` and `spend_summary` complete the record. The `type` field reads `"spend_limit_increase_request"`. The Deny Spend Limit Increase Request endpoint calls this response object `BetaSpendLimitIncreaseRequest`.